**Questions platform engineers ask about Claude Code in CI/CD**

*What does Claude Code do in a pipeline that scripts don't?*
It takes on the judgment steps that used to wait for a human: triaging a flaky test, writing the changelog, finding out why the build broke. In the AI-native SDLC playbook's CI/CD play, it does this non-interactively within pipeline jobs.

*Can we adopt this play first?*
It has two prerequisites, AI in the PR review loop and hooks as approval gates. Gates have to be in place before automation speeds changes through them.

*What is a sensible first job?*
A read-only one. Give a step the condition `if: failure()` and have it run:

```
claude -p "Read the build log at out/build.log. Identify the most likely cause, say whether the failure looks flaky or real, and write a three-line summary for the PR thread." >> triage.md
```

Summarizing a flaky test and drafting the changelog are equally suitable starting points.

*Could the agent push straight to main once it writes code?*
No. Write steps, such as lint fixes, updates to generated docs or responses to review comments via @claude mentions, are added behind the existing gates. Branch protection makes each of the agent's changes arrive as a PR.

*How do we know it's working?*
For an early signal, use the CI/CD pipeline logs to calculate the share of failures that were triaged without paging a human. For the lagging view, watch the DORA (DevOps Research and Assessment) measures, which your CI system and deployment tooling already produce.